The `k12-lesson-plan-creation` output contract, from Anthropic's anthropics/k12-teacher-skills repository, restricts highlighting to the few moments a teacher must not miss. It names three examples: a warning ("do not resolve the debate yet"), a collect-before-moving-on, and the one make-or-break move of a phase. The contract gives its reason in one sentence: "A page where everything is emphasized highlights nothing." The rule is a hard requirement for every document in a lesson package.